Email triage, meeting prep, status update drafts and other administrative tasks take up the part of the workweek that is not pure legal work, and Anthropic says businesses are using Claude to manage them. Such overhead spans multiple apps and multiple steps. In its guide "Claude for the legal industry," Anthropic says one tool can handle an NDA (non-disclosure agreement) redline, an inbox clear-out and deposition prep in a single day, and the product it calls well suited to this is Claude Cowork.